Three engineers at a crossword publisher each prefer a different language: TypeScript, Python and Go. They need one long-running process on their own server to execute a puzzle-checking agent's tools, and they want to know what each choice requires them to install.

That process is an SDK worker for a self-hosted sandbox in Claude Managed Agents (beta, header `managed-agents-2026-04-01`). The requirements differ by language:

| SDK worker | Extra host requirements |
| --- | --- |
| TypeScript | Node.js 22 or later, with `unzip` and `tar` on the `PATH` |
| Python | No additional binaries |
| Go | No additional binaries |

Python and Go get by without extra binaries because their standard libraries handle archive extraction. If the team picks TypeScript, a server running an older Node.js release or lacking `unzip` has to be updated first. Whichever language wins, the host must also be Linux or macOS with `/bin/bash` at that exact path.